Top-level `system` and `tools` stand in for mid-conversation `role: "system"` messages when a Claude API route reaches a model that doesn't accept them, such as Claude Sonnet 5. Leave the messages out of that model's requests only, and put the instructions and tools still in force in its top-level fields. Keep the messages in the stored history, then send the full history again on a model that accepts them. The pair diff in the preserved-thinking tooling can flag those switch pairs; when these messages are the only difference, that is not a finding.